After creating a workspace for its customers, a team behind a code-review product wants a quick way to tell whether setup put the right party in charge of reviewing safety cases. They enabled Enterprise Frontier Safeguards (EFS) on Claude Platform, but nobody knows where to look for confirmation.

The check lives in the Claude Console. An admin opens the Workspaces page at https://platform.claude.com/settings/workspaces, brings up the side panel for the EFS workspace, and reads the **Case review by** value. Either of two values is correct:

* **My organization**
* **My organization (approved user profiles only)**

These fit with EFS turning off Anthropic Human Review, an Anthropic team's review of safety monitoring findings, for that workspace. Verification has a further part: before real traffic flows, the team confirms that the bucket change has taken effect.